A developer of a tool for novelists chops manuscripts into small pieces before sending them to Claude Haiku 4.5, then stitches the feedback together. Authors also want comments on cover mockups. He needs to know how much fits in one request.

Claude Haiku 4.5 has a context window of 200K tokens, which is roughly 150k words. A 90,000-word manuscript sits well under that figure, so the chopping can go for books of that size. The model's maximum output is 64K tokens on the synchronous Messages API, and his feedback per request has to stay within that limit.

Cover mockups work as well, since Claude Haiku 4.5 accepts both text and images as input. Its output is text only, so it can critique a cover in words but returns no image.